# Design note: what the developer portal reveals about a private repository

The developer portal for Anthropic's directory (claude.ai/directory/manage) accepts plugins from private GitHub repositories, but it reads one only under three conditions. The submitter's connected GitHub account must be able to push to the repository. The submitter must agree to the source upload. The Claude GitHub App must be installed on the repository and connected to the submitter's Claude organization.

## Consent to the upload

The portal states the situation with **This repository is private.** and asks for confirmation that the source is uploaded to Anthropic for automated scanning and is visible to Anthropic reviewers. Without that agreement, the portal doesn't read the repository.

## One message for several causes

Before the submitter has agreed to the upload, **Validate** gives a single response to three different access problems. If the GitHub account isn't connected, can't see the repository, or can't push to it, the only text shown is **Couldn’t find that repository, branch, tag, or commit**. The portal doesn't confirm that a private repository exists to a person who can't see it.

## A consequence for people in several organizations

The portal uses the GitHub account connected to claude.ai in the organization the person is submitting from. A connection made in a different Claude organization doesn't carry over. A developer with push rights to the repository who connected GitHub only in another organization counts as not connected here, and sees the "couldn't find" message for a repository that does exist. Connecting GitHub in the current organization removes that cause.